After lunch breaks, Sunita wonders whether her long Claude Code conversation still has its cached prompt or whether it has lapsed. She kept a kitchen timer as a rough guide and wants a proper indicator in her own extension.

Claude Code 2.1.333 (November 30, 2026) exposed this information to mods, which are plugin code that calls the `$` API and hooks events. The release added `promptCache` in two places: the result of `$.session.usage()` and `session.measure`. It reports three things: whether the prompt cache is warm, when it expires, and why it last missed.

Sunita's mod can call `$.session.usage()` and read `promptCache` to display the warm status and the expiry. When the cache has missed, the same value tells her the reason for the last miss.